**Already on `web_search_20260209`. Is there anything newer, and would I lose result filtering by moving?**

One newer version of Claude's web search tool exists: `web_search_20260318`, the latest of three. It retains dynamic filtering, in which Claude runs code to filter search results before they reach the context window (available with Claude 4.6 and later models and Claude Mythos Preview). On top of that it adds response inclusion control, meant for agentic workflows.

In a Python Messages API call, the tool entry becomes:

```python
tools=[{"type": "web_search_20260318", "name": "web_search"}]
```

The data retention position matches the version you're on. Like `web_search_20260209`, it is by default not eligible for Legacy ZDR, EFS ZDR (both forms of Zero Data Retention) or HIPAA readiness, because dynamic filtering is in use.